Switching `region` away from `us-east-1`, or aiming `address` at a different Vault, leaves a self-hosted Claude Managed Agents server unable to find vault credential secrets that it wrote to the secret manager before the edit. The same happens with a new `type`, `prefix`, `project`, or `vault_url`, with a change to the optional HashiCorp Vault settings `mount` or `namespace`, and with deleting the whole section. Only putting the previous values back recovers access, so settle them once in the `secret_store` section.